A genealogy site turns family records into short biographies with Claude. To decide whether a biography is finished, its developer checks that the text ends with a period, and that test passes some broken drafts and rejects some good ones.

Guessing is unnecessary, because every Claude API Messages response states why generation ended in its `stop_reason` field. There are seven values:

- `end_turn`: Claude finished naturally.
- `max_tokens`: the `max_tokens` limit was hit; increase it or use streaming.
- `stop_sequence`: a custom stop sequence was hit.
- `tool_use`: Claude wants a tool called; execute it and continue.
- `pause_turn`: the model paused and can be resumed (agentic flows).
- `refusal`: Claude refused for safety reasons; check `stop_details`.
- `schema_enforcement_failed`: the output never matched your schema; discard it and run no tools.

In TypeScript, the punctuation test becomes:

```typescript
const finishedNaturally = response.stop_reason === "end_turn";
```